A severity tier belongs to the cause of a prefix edit in a Claude API preserved-thinking migration. A prefix edit is a change to the system prompt, the tools or earlier messages that invalidates later `thinking` blocks on models with preserved thinking, such as Claude Fable 5.2. Rolling truncation is tier 3 (recurring) wherever it shows up, and a system prompt re-rendered with a date or counter is tier 1 (accidental). Individual conversations are never assigned a tier, however badly they break.